# The git identity check on isolation worktrees

Claude Code isolates a session or a subagent by giving it a worktree, a separate checkout whose files can be edited without colliding with the main checkout. Before adopting a directory for that role, Claude Code examines the directory's git identity. The examination happens in three situations: when it creates a worktree, when it enters one that already exists, and when it reuses one from an earlier run. A directory that fails produces an error beginning `Refusing to use <path> as an isolation worktree`.

The most common reason is that the directory's git metadata resolves into the main checkout. Its `.git` file may point at the main repository's own `.git` directory, or a `core.worktree` redirect may make git resolve its working tree to the main checkout. In either case, an ordinary command such as `git reset --hard`, run from that directory, would act on the main checkout and not on the worktree.

An unreadable `.git` entry also leads to refusal. When the directory has a `.git` entry that Claude Code can't read, it declines the directory and does not assume the worktree is safe.

Directories with no git metadata at all, such as those made by a `WorktreeCreate` hook, follow a separate rule. They pass only when no git repository contains them. Inside a repository, git resolves such a directory to that repository's checkout, and Claude Code refuses it with the `git resolves its working tree to` message. Hooks should therefore create their directories outside any repository.

A refusal doesn't remove anything. Claude Code leaves the directory on disk because it may hold work, so copy out any changes you need before you recreate the worktree.